The Spark plugin for Claude lets a user handle email from inside a conversation with Claude. A person first asks questions about their inbox and then has Claude do the work, which includes reading threads, organizing the inbox and drafting replies. All of this happens without leaving the conversation. Spark is listed in the Claude marketplace and connects to Spark on macOS or Windows.